**I maintain a small internal layer around our Claude calls: logging hooks, request signing, that sort of thing. How deep into it does the SDK 1.x HTTP change reach?**

It reaches all of the middleware that sits in the SDK's request path. The `anthropic` Python SDK 1.x uses `httpx2`, the API-compatible fork of `httpx`, and converting just the outermost object you give to `Anthropic(...)` leaves the job unfinished. Three kinds of project code are re-based onto `httpx2` too:

- Transport subclasses: `class TracingTransport(httpx.BaseTransport)` becomes `class TracingTransport(httpx2.BaseTransport)`.
- Authentication flows: a request signer written as an `httpx.Auth` flow moves to the `httpx2` class of the same name.
- Hooks: the type annotations on your `event_hooks` callables, such as the logging functions, name `httpx2` types.

When a custom transport delegates to an inner `httpx.HTTPTransport()`, convert that inner transport as well.